**Q: I keep seeing Anthropic distinguish "commercial" from "consumer" products when it talks about deleting data. What counts as commercial, and which side are Team and Enterprise on?**

Anthropic's commercial products include Claude for Work and the Anthropic API. The data deletion guidance for Claude Team and Enterprise plans belongs on that commercial side, and it does not cover consumer products such as Claude Free, Pro and Max.

For a Team or Enterprise user, that guidance says that conversations are maintained in the product so the history can be viewed, that deleting a chat removes it from visible history, and that Anthropic also retains data in its backend systems. One detail for developers: the Anthropic API is commercial too, but deleting data sent via the API is explained in its own separate guidance.